**`user.message` at `requires_action` in Claude Managed Agents (async tools)**

In a Claude Managed Agents session created with `async_tools={"type": "enabled"}`, a `user.message` event is accepted even when the session's stop reason is `requires_action`, and a `system.message` may follow it within the same request. The message leaves open tool calls alone: except after some stops, it neither answers nor cancels them. The agent's reply can come before or after those calls end. Some requests still fail with a 400 at `requires_action`, such as a `user.define_outcome`, or a `user.message` combined with a `user.interrupt` in one request. A `user.message` also gets a 400 once the session is at its budget.